Deciding whether a message is a receipt, invoice or payment confirmation is delegated to AI in the Finance Email Tracker example of the email-agent demo's UI State and Components Specification (anthropics/claude-agent-sdk-demos). The listener builds a prompt from `email.subject`, `email.from` and `email.bodyText?.substring(0, 1000)`, so text past 1000 characters is not sent. It passes that prompt, a JSON schema and the model value `"haiku"` to `context.callAgent({ prompt, schema, model: "haiku" })`, then uses `as FinancialClassification` to give the answer this TypeScript type:

```typescript
interface FinancialClassification {
  isFinancial: boolean;
  confidence: number;
  amount: number;
  category: string;
  type: 'expense' | 'income' | 'other';
  date: string;
  description: string;
}
```